**My B12 site is already live. Am I right that Claude can go into the B12 editor and make design changes itself, rather than just telling me what to click?**

Yes, with the B12 plugin from the Claude marketplace. Its `b12-website-editor` skill, also called B12 Website Editor, edits and improves a live B12 website using Claude's browser access in Claude Cowork. With this skill, Claude can take screenshots, scroll, click, and type directly into the B12 editor to apply design changes. Claude is the one operating the editor through the browser. Two conditions apply: the site is a live B12 website, and the work happens through browser access in Claude Cowork.